A procurement manager at a retailer must decide whether to mandate one AI coding assistant or leave the pick to developers, and he wants to see how another large firm handled it. Capitec, the South African bank in Anthropic's customer case study, put its AI guardrails in place first and then let people choose their own tools. Engineers chose Claude Code, and many were asking for it before the bank rolled it out. Group CIO Andrew Baker explained, "From a software development perspective, Anthropic was way ahead. The decision to use Claude wasn't even a decision." HR, marketing and the rest of head office moved to Claude Enterprise the same way. "We don't tell people what tool they should use," Baker said. "They just use it."